A status badge on a radio station's internal dashboard turns green whenever the release script prints a line starting with "Session idle". Yusuf built it on the belief that the rest of the line never changes.

It can change. The script is the Python tutorial program for async tools in Claude Managed Agents (beta, header `managed-agents-2026-04-01`), and it prints whichever stop reason the `session.status_idle` event names, which is not always `end_turn`:

```python
case "session.status_idle":
    # At requires_action, a call waits on you, so keep reading
    if event.stop_reason.type != "requires_action":
        print(f"Session idle: {event.stop_reason.type}")
        break
```

One stop reason never reaches that line. At `requires_action`, a call is waiting on the client, so the turn isn't over and the program goes on reading the stream. Yusuf's badge should turn green only on `Session idle: end_turn` and display any other stop reason for someone to look into.